Writing an internal guide for her design studio, Hana has already documented how colleagues search for stock visuals in Claude and how they license them. She wants her inventory of the connector's functions to be complete and wonders what she has missed.

The Getty Images MCP server's page in the Claude marketplace lists 17 tools in total. Four are search tools and five relate to licensing. The remaining eight are:

```
asset_grid_by_ids
build_brief
confirm_curated_set
get_comp_image
get_comp_video
get_images_details
get_videos_details
show_selection
```

Two pairs come in image and video versions: `get_comp_image` with `get_comp_video`, and `get_images_details` with `get_videos_details`. Adding these eight brings Hana's count to 17. Her guide should also note that the server requires an existing Getty Images Premium Access subscription or Editorial Subscription permission.